**When I download a Plugin version through the Claude API, do I get the archive that's stored, unchanged?**

Yes. Download Plugin Version Archive, one of the Claude API's organization endpoints, returns one version's `.zip` archive exactly as stored. The request is a GET on the version's path with `/content` appended:

```
GET /v1/organizations/plugins/{plugin_id}/versions/{version}/content
```

Fill in `{plugin_id}` for the Plugin and `{version}` for the version whose archive you want. Each call downloads the archive of a single version. Without the `/content` suffix, the path belongs to a different endpoint, Get Plugin Version, which retrieves one version of a Plugin by its ID or the Plugin's newest version.